Four cases let Anthropic SDK for Go code add a runtime check unflagged: null-checking an optional value; a value that decides a security or permission question; a tool runner parsing a model's tool input into the tool's declared type; and reading into a possibly non-object error body where that read would otherwise throw, with the fields read passed through as-is. Elsewhere, a new check of an API response (model tool input included), or type check of input the caller's types cover, is Important if the code could continue without it. Robustness, idiom and clearer errors for values that would fail anyway don't count as reasons, says anthropic-sdk-go's `REVIEW.md`.